**Schema notes: loading Linked billing cost rows into a warehouse**

This table stores per-customer cost data for an app using Linked billing in Claude Platform OAuth, a Beta Service whose parameters can change. Under Linked billing, some requests bill the customer's own Claude organization and others bill ours.

**Origin.** Rows come from the cost endpoint of the Usage and Cost Analytics API, which reports for each user profile. Like the Claude Console, it includes both customer-paid requests and requests we pay for, so the table mixes the two.

**Grain.** Each load produces one row per profile. The loader achieves that by grouping on `user_profile_id` alone and sending no `time_bucket_width`. Profiles without usage in the requested range produce no row.

**Columns.**

| Column | We paid for the request | The customer paid for the request |
| --- | --- | --- |
| `amount` | Its cost, the same measure as **Your spend** in the Console | 0 |
| `list_amount` | Its list price | Its list price |

Summing `amount` gives our own cost. Summing `list_amount` gives list price across both payers, so it must not be labeled as our spend.

**Derived column.** The API has no payer field to copy and no payer filter to split the load by. We compute our own flag, `likely_customer_paid`, which is true when `amount` is 0 and `list_amount` is above 0. That pattern usually means the customer paid for everything in the row, and the column name keeps that uncertainty visible to analysts.